**The goal can be reached before you answer**

You might open a confirmation request and find that its purpose has already been accomplished. The call itself never started, yet the agent got to the same result by other means while the request sat unanswered. This is a possibility to expect in Claude Managed Agents sessions that use async tools, the feature in which an agent makes tool calls from scripts and is not stopped by a waiting call. Managed Agents is a beta, identified by the header `managed-agents-2026-04-01`.